**Writing tests for our Claude stream handler. Can I assert that thinking chunks are similar in size, and that a blank delta marks a block with no text?**

Both assertions would fail against the real Claude API.

Chunk size is uneven. The stream processes content in batches, so thinking text can arrive in large chunks between smaller ones.

A blank delta proves nothing about its block. An empty `thinking_delta` event can arrive in a block that also carries text, so keep appending until `content_block_stop` closes the block, and only then judge whether it has any text. A useful fixture mixes short deltas, one long one and an empty one inside a single thinking block.